**Is there a type-name cheat sheet for the Claude PHP SDK's structured outputs? I keep guessing whether `bool` shows up as "bool" in the schema.**

It shows up as `"boolean"`. Structured outputs have Claude answer in JSON that follows a schema, and the PHP SDK infers that schema from the native PHP 8 types on your model's properties. The four scalar types translate as follows: `bool` gives `"boolean"`, `int` gives `"integer"`, `float` gives `"number"`, and `string` is the only one that keeps its name, `"string"`.

```php
use Anthropic\Lib\Concerns\StructuredOutputModelTrait;
use Anthropic\Lib\Contracts\StructuredOutputModel;

class Recipe implements StructuredOutputModel
{
    use StructuredOutputModelTrait;

    public string $name;      // "string"
    public int $servings;     // "integer"
    public float $rating;     // "number"
    public bool $vegetarian;  // "boolean"
}
```

None of these four properties is nullable, so all of them become required fields.